Subagent overuse is a pitfall to watch for when building agents on Claude Opus 4.6. The model leans strongly toward subagents, the specialized agents it can delegate work to, and it might spawn them where a simpler, direct approach would have been enough. Code exploration shows the pattern: Claude Opus 4.6 might start subagents to look through a codebase although a direct grep call is faster and sufficient. The fix is made in the prompt, by stating explicitly which situations warrant subagents and which do not.